# Troubleshooting: a mock server never matches organization `update` calls

**Applies to:** the beta `client.beta.organization` methods of the Anthropic TypeScript SDK.

**Symptom.** Tests run against a mock HTTP server. Handlers for reads match, but handlers written for updates, registered as PUT or PATCH, are never hit.

**Cause.** The SDK's `update` methods for users, workspaces, workspace rate limits, workspace members, workspace service accounts, compliance settings, the IP allowlist and Google project data controls all send POST to endpoints under /v1/organizations/. None of them uses PUT or PATCH.

**Fix.** Register the update handlers as POST. For the four resources below, the update shares its path with the GET that reads the resource, so the mock has to tell them apart by verb. In the calls, `{ ...params }` is the request parameters object.

- **A user.** `client.beta.organization.users.retrieve(userID)` and `client.beta.organization.users.update(userID, { ...params })` both use /v1/organizations/users/{user_id} and return `BetaOrganizationUser`. The listing call, `users.list({ ...params })`, is GET /v1/organizations/users and needs a `BetaOrganizationUsersPage` response.
- **Compliance settings.** `client.beta.organization.complianceSettings.retrieve({ ...params })` and `.update({ ...params })` use /v1/organizations/compliance_settings and return `BetaComplianceSettings`. The path has no ID segment, and the methods take no ID argument.
- **The IP allowlist.** `client.beta.organization.ipAllowlist.retrieve({ ...params })` and `.update({ ...params })` use /v1/organizations/ip_allowlist and return `BetaIPAllowlist`, also without an ID.
- **A Google provider project's data controls.** `client.beta.organization.providers.google.projects.dataControls.retrieve(projectNumber, { ...params })` and `.update(projectNumber, { ...params })` use /v1/organizations/providers/google/projects/{project_number}/data_controls and return `BetaGoogleManagedProjectDataControls`. The project number is the first argument.

**Check.** After the change, each of these four paths should have one GET handler and one POST handler.